A conversation whose earlier content was edited can make a Claude Messages request fail with a 400 error saying that a thinking block is bound to a different conversation. That message means the content before the block changed after Claude produced it. Submit such a conversation as an item in Message Batches, on a model with preserved thinking like `claude-sonnet-5-6`, and the error never arrives, provided the item gives no value for `prefix_mismatch_behavior` under `thinking.block_binding`.